**How to set up a memory-enabled agent with Claude Managed Agents in Python**

These steps follow the Claude Cookbook memory store guide of April 24, 2026. Memory stores, which are named containers for text files that an agent keeps across sessions, were in the Claude Managed Agents public beta on that date, so the API may change before general availability.

**1. Meet the prerequisites.** You need Python 3.11 or later and an Anthropic API key with access to the Claude Managed Agents beta, exported as `ANTHROPIC_API_KEY`. Memory store methods also require a recent Python SDK release. The guide installs `anthropic>=0.91.0`; `uv add anthropic` and `pip install -U anthropic` install the SDK too.

**2. Create the client and the store.** There is no header to set by hand, because methods under `client.beta` add `anthropic-beta` themselves.

```python
from anthropic import Anthropic

client = Anthropic()

store = client.beta.memory_stores.create(
    name="Shopper Preferences",
    description="Personal shopping preferences for a single customer.",
)
print(store.id)  # memstore_01...
```

**3. Create the environment**, the container that the agent runs in.

```python
environment = client.beta.environments.create(
    name="shopping-demo",
    config={"type": "cloud", "networking": {"type": "limited"}},
)
```

**4. Create the agent with the built-in toolset.** That toolset contains the file tools used to read and write memory.

```python
agent = client.beta.agents.create(
    name="Personal Shopper",
    model="claude-sonnet-4-6",
    system="You are a personal shopping assistant for a retail brand.",
    tools=[
        {
            "type": "agent_toolset_20260401",
            "default_config": {
                "enabled": True,
                "permission_policy": {"type": "always_allow"},
            },
        }
    ],
)
print(agent.id)  # agent_01...
```

The ID prefixes tell the two objects apart: `memstore_` for the store and `agent_` for the agent.